# Decision guide: Claude for Outlook cannot search, read attachments, or change a draft

When features of the Claude for Outlook add-in stop working, the set of broken features points to the cause. Start by noting which ones fail.

**Only triage, search, and free/busy lookups fail.** These features look beyond the open email, so mailbox access may not be approved yet. Pursue that approval first.

**Claude also cannot read attachments on the open email or change a draft you have open.** Three causes are worth checking, depending on where you run Outlook.

*Are you in Outlook on the web with Chrome or Microsoft Edge?* Check the browser version. At version 137 or earlier, these features may not work. Update the browser to the latest version and restart it. Ask your IT administrator if you cannot update it yourself.

*Are you in Outlook on Windows?* That client shows add-ins in the Microsoft Edge WebView2 Runtime, and the same threshold applies: version 137 or earlier may break these features. By default the runtime updates itself, on a separate track from Outlook and Microsoft 365 updates. An outdated runtime suggests that your organization may manage its updates. Ask your IT administrator to bring it to the latest version, then restart Outlook.

*Is a content blocker running?* Some content blockers, such as ad blockers, have the same effect even in a current browser. Turn the blocker off, reload the page or restart Outlook, and try again.